**Per-message effort: beta coverage at a glance**

Per-message effort, which changes effort mid-conversation through a `system` message, is in beta for `claude-fable-5-2`, `claude-fable-5-1`, `claude-mythos-5-2`, `claude-mythos-5-1`, `claude-opus-5-6`, `claude-opus-5-5`, `claude-opus-5`, `claude-sonnet-5-6`, `claude-sonnet-5-5` and `claude-haiku-5-5`. The beta platforms are the Claude API, Amazon Bedrock, Amazon Bedrock (`bedrock-runtime`), Claude Platform on AWS, Claude Models on Google Cloud (Anthropic managed and Google managed) and Microsoft Foundry. Some platforms support only part of the model list.